A Terraform apply against a Slack workspace that fails with nothing changed may come from the API declining to clear a stored setting. Two settings are documented as causes. Clearing `guest_policy` is something the API can refuse, while clearing an `environment_id` that names a restricted runner pool is refused. Copying the stored value into the `settings` argument resolves it. This behavior belongs to the `anthropic_beta_claude_tag_slack_workspace` resource in the Anthropic Terraform provider.